**redaction.md in the root-cause-capa skill**

`redaction.md` is a reference file of the root-cause-capa skill in Anthropic's Claude for Manufacturing plugin, found at `plugins/claude-for-manufacturing/skills/root-cause-capa/reference/redaction.md` in the anthropics/claude-plugins-official GitHub repository. It covers turning an internal 8D, the structured problem-solving report a plant writes about a nonconformance, into a customer-facing pack. The file treats the internal 8D and the customer version as different documents, and it requires the difference between them to be "visible and approved", never applied quietly.